**Why a condition does not narrow a `next.to(e, "user")` reopen**

Wrapping `next.to(e, "user")` in a condition inside a Claude Code hook leaves the reopen just as wide. The host looks only at the matcher and door of each hook spelling that call, compared with the dispatch as raised, which lets a mod in the same hooks worker trigger the reopen even when the branch was not taken. Two cases keep the guard on: an argument rewritten into such a matcher by a member above makes the call fail in the opener's hook, and a RegExp beyond 65,536 characters is not read, so the reopen is refused. These rules govern skipping the sec-default mod.